# Glossary: thinking vocabulary for the Claude Messages API

**Thinking block.** A `content` block of type `thinking` that holds either Claude's reasoning or a single progress update. One response may contain none, one, or several in a row. They precede `text` and `tool_use` blocks, although a response that uses server tools can have more of them after a tool result.

**Empty thinking block.** A `thinking` block whose `thinking` string is `""`. It can occur with every `display` value and remains valid provided that it has a signature, the encrypted copy of the full reasoning. If you insert your own text into such a block, the API ignores it.

**Redacted thinking block.** A block of type `redacted_thinking`, which the API can return when safety redaction removes part of the reasoning. It has encrypted data and no text. Don't confuse it with the empty block produced by `display: "omitted"`; the two are distinct. Send it back as you would any thinking block. A filter that retains only the `thinking` type loses it without warning and breaks the turn.

**`content_block_start`.** The stream event that opens a block. For a `thinking` block it shows an empty `thinking` string that later deltas fill. For a `redacted_thinking` block it delivers the entire block at once, and an estimated token count can come afterward.

**`thinking_delta`.** The stream delta for thinking text. Its payload depends on `display`:

- `"titles"`: each event with text holds one thinking title.
- `"updates"`: progress update blocks have text, and reasoning blocks have an empty string.
- `"omitted"`: an empty string, sent in at least one event.
- `"summarized"`: the summary text, which on some models, including Claude Opus 5.6 and Claude Sonnet 5.6, comes only after the reasoning ends.